The infringement-triage skill in Anthropic's ip-legal plugin, from the claude-for-legal repository, lists six topics for a copyright matter. Claude is to walk ownership, registration, access, substantial similarity and fair use. The sixth topic, the DMCA (Digital Millennium Copyright Act) safe harbor, is covered only if it is applicable. The result is a set of flagged factors for attorney review, not a finding that a work was or was not infringed.